A marketing coordinator remembers that a finished video was saved last month and needs a working link to download it again. She would also like to reread the conversation that led to it without leaving Claude.

The Motion plugin, listed in the Claude marketplace on claude.com, covers both needs. It lets users browse existing Motion chats, read their messages, check the status of existing jobs, and retrieve saved video exports with fresh download links. She adds it with the listing's "Add to Claude" link, finds the earlier chat, reads its messages and retrieves the saved export.

If she then decides to change the video or make a new one, the plugin is the wrong place. Videos are created and edited only in the Motion app at https://motion.so.